The setup files for a customer-owned Amazon S3 bucket in Enterprise Frontier Safeguards (EFS, beta) contain no lifecycle rule for three kinds of leftover objects. Under `slab/`, Anthropic reviews each day's objects for deletion for a limited number of days only, and whatever it hasn't deleted by then remains. Under `slab-manifest/`, objects accumulate because Anthropic's software never deletes them. Under `media/`, an interrupted or repeated write can leave objects that Anthropic stops tracking. Those remain encrypted, and a monthly cleanup searches for them but can leave them where they are.